**Q: Imports for the full FastMCP server example in Anthropic's mcp-builder Python guide?**

The complete example server in the mcp-builder skill's Python MCP Server Implementation Guide (anthropics/skills repository) opens with five import lines:

```python
from typing import Optional, List, Dict, Any
from enum import Enum
import httpx
from pydantic import BaseModel, Field, field_validator, ConfigDict
from mcp.server.fastmcp import FastMCP
```

`FastMCP` is the MCP Python SDK's high-level server framework and comes from `mcp.server.fastmcp`. The four `pydantic` names define and validate tool inputs. `Enum` backs the `ResponseFormat` choice between Markdown and JSON, the `typing` names supply type hints, and `httpx` makes the HTTP requests. The `json` module is absent from the top of the file because the example imports it inside the tool's JSON output branch.